A developer at a nonprofit knows Google's cloud well but has barely touched Amazon's. Her app runs on Cloud Run with a Cloud SQL database, and she cannot tell which Amazon services would take their place.

Design, the third phase of the Migration to AWS plugin in the Claude plugin marketplace on claude.com, does this matching. It maps each Google Cloud Platform (GCP) service to its Amazon Web Services (AWS) equivalent. The plugin's listing gives two examples that fit her app: Cloud Run maps to Fargate, and Cloud SQL maps to RDS. Design follows Discover, which inventories GCP resources from Terraform files, and Clarify, which gathers requirements through a questionnaire. It comes before Estimate and Execute. She can point the plugin at the project holding her `.tf` files and use a prompt such as "Migrate Cloud SQL to RDS".